**One relevance score per summary, from 0 to 10**

A single number between 0 and 10 is all that the Claude Cookbook guide "Summarization with Claude" asks of the model when judging how well a legal document's summary matches a query. Every summary gets its own request, whose prompt pairs that summary with the query and says to output only the numeric value. The Python call looks like this:

```python
client.messages.create(
    model="claude-haiku-5-5",
    max_tokens=1024,
    output_config={"effort": "low"},
    messages=[{"role": "user", "content": prompt}],
)
```

This scoring loop lives in the `rank_documents` method of `LegalSummaryIndexedDocuments`, whose `top_k` argument defaults to 3.